**Counting the keys in our Default Workspace returns zero after the upgrade.** The code counts API keys whose `workspace_id` is `null`. We're on Claude Admin API version `2026-10-21` now.

That test belongs to `2023-06-01`. In `2026-10-21` the `workspace_id` field is removed from API keys, and default-workspace keys report a real ID inside `scope`. Replace the check with these steps:

1. Call List Workspaces with `include_default=true`.
2. Take the ID of the workspace named `"Default"`.
3. Count the keys whose `scope.workspace_id` equals that ID.

The result may be lower than your old count. Under `2023-06-01`, `null` also covered organization-scoped keys, which now have a `scope` of `{"type": "organization"}` and won't match the comparison.